# List, decide, resolve: the three stages of an automated increase-request review

In Claude Enterprise, a spend limit increase request is a member's request for a higher spend limit. The Spend Limits API, available only to Claude Enterprise organizations, lets a scheduled job process these requests. Two of the job's three stages are API calls, and the middle stage is yours.

**Listing.** With a key that has `read:spend_limits`, the Python SDK fetches the open queue:

```python
increase_requests = client.beta.organization.spend_limits.increase_requests.list(
    status=["pending"], limit=100
)
```

A pending request identifies its requester in `actor.user_id`. It also includes `spend_summary`, a live view of that person's current effective `amount` and `period_to_date_spend`. These fields supply what a decision needs, and no second lookup is required.

**Deciding.** The approval policy is written by the organization and runs in the job. A simple version approves automatically when the member's present `amount` falls below a chosen threshold and sends larger caps to a human reviewer. Express the threshold in the units the API uses: monetary values are decimal strings in minor units, so a USD threshold of $500 is compared against `"50000"` cents.

**Resolving.** Both outcomes need `write:spend_limits`. An approval must state the new cap, because the request itself carries no amount:

```python
increase_request = client.beta.organization.spend_limits.increase_requests.approve(
    "slir_01AbCdEfGhIjKlMnOpQrSt", amount="75000", suppress_notification=True
)
```

In USD, this grants $750. A refusal goes to `POST /v1/organizations/spend_limit_increase_requests/{id}/deny` with the same request ID. The `suppress_notification` option is for organizations whose own system informs the requester of the result.